The commerce-evals skill is one of the skills in commerce-builder, a Claude Code plugin kept in the GitHub repository anthropics/commerce-agents. It deals with authoring and running behavioral evals for a shopping agent or a merchant agent. Its subject matter is the case shape, the authoring rules, code graders and judges, the run pattern, and poisoned fixtures. According to its own description, it should load when someone is writing eval cases or rubrics or deciding how a suite runs.